**Rules for a hold on `wait`**

A hold is the period when your application leaves Claude's `wait` call unanswered. With Claude API async tools (on models that support them), skip the hold in two cases. If no call is running, no result can arrive. If the response also calls another tool, including a server tool call or an MCP connector call with no result, holding would delay that tool's first result, because one message answers every call of a response. In all other cases, hold until the first of these: a running call has a result to send, the user sends a message, or the time limit passes.